**If I allowlist my module's domain, will `proxy.golang.org` then treat it like a `github.com` module?**

It won't. In a Claude Managed Agents (beta) cloud environment with `limited` networking, `proxy.golang.org` and `sum.golang.org` fully serve most modules whose host is a well-known public one, `github.com`, `golang.org` and `k8s.io` being examples. That list of module hosts belongs to Anthropic, and nothing in `allowed_hosts` alters it. Go's module services and sites are handled specially in another way too: `proxy.golang.org`, `goproxy.io`, `go.dev` and similar hosts accept only some `GET` and `HEAD` requests, and adding them to `allowed_hosts` doesn't lift that restriction.